**Questions and answers: what Sett and its customer said about Claude**

Sett builds AI-powered playable ads, which are interactive mini-games used to acquire users for mobile games. The statements below come from Anthropic's case study on Sett, which names Opus 4.5 as the core model in the company's architecture.

**What did Sett want from a model?**
Yoni Blumenfeld, CTO and Co-Founder, said logic alone was not enough. Sett was looking for a model able to grasp abstract concepts such as "taste" and to produce an end product that users would find "genuinely attractive and fun."

**How did Blumenfeld describe Claude's showing in testing?**
"In our comparative tests against other leading models, Claude demonstrated a superior ability to handle our creative coding tasks," he said.

**How far did Sett commit to Claude?**
According to Blumenfeld, the trust Sett built in Claude's capabilities and consistency led the company to base foundational architectural decisions on Claude's technology. He summed up his view with, "We believe that Claude is the way to win."

**What did a Sett customer report?**
Daniel Fridman, Performance Lead at Papaya, said, "Creative is the fuel for growth, and Sett makes sure you never run out." He credited Sett with helping Papaya test bold ideas and adapt to new trends, and said work that once took weeks or even months now takes days.

**Whose claims are these?**
The comments on model requirements, testing and trust are Blumenfeld's, speaking for Sett. The comments on speed and testing bold ideas are Fridman's, speaking for Papaya as a customer.